# How to Set Up Anthropic's Customer Support Plugin

The Customer Support plugin lives in Anthropic's knowledge-work-plugins repository on GitHub. It is designed primarily for Cowork, Anthropic's agentic desktop application, but it also works in Claude Code. Support teams get ticket triage, escalation management, response drafting, customer research and knowledge base authoring from it.

**Step 1: Install.** Add the marketplace first, then install the plugin from it:

```
claude plugin marketplace add anthropics/knowledge-work-plugins
claude plugin install customer-support@knowledge-work-plugins
```

**Step 2: Review the included connections.** The plugin reaches outside tools through MCP connections. These are included:

| Category | Tool | What it supplies |
|---|---|---|
| Chat | Slack | Internal discussions and customer channel context |
| Support platform | Intercom | Ticket history and customer conversations |
| CRM | HubSpot | Account details and contact information |
| Knowledge base | Guru, Notion | Internal documentation and runbooks |
| Project tracker | Atlassian | Bug reports and feature requests |
| Email and cloud storage | Microsoft 365 | Customer correspondence |

**Step 3: Connect your tools.** For the best experience, the plugin's README recommends connecting your support platform, knowledge base and communication tools. If you leave them unconnected, you provide the customer context manually.

**Step 4: Check `CONNECTORS.md` when something is unclear.** That file, part of the plugin, is the place to look up a placeholder you do not recognize and to confirm which tools are connected. It also lists alternative tools in each category, which matters if your team uses something other than the products in the table.